**Q: My understanding is that a Claude Code plugin can't assume where it will be installed, and that's why there's a special variable for paths. Have I got that right?**

Yes. The variable is `${CLAUDE_PLUGIN_ROOT}`, and the plugin-structure skill in Anthropic's plugin-dev plugin says to use it for all intra-plugin path references, meaning paths from one part of the plugin to another. Plugins land in different locations depending on the installation method (marketplace, local or npm), operating system conventions and user preferences. The skill names four uses: hook command paths, MCP server command arguments, script execution references and resource file paths. A typical reference looks like this:

```json
{
  "command": "bash ${CLAUDE_PLUGIN_ROOT}/scripts/run.sh"
}
```